The `model` argument of a Claude Managed Agents dream sets the price of its tokens, which are billed at that model's standard API token rates. A dream is a research preview job that reorganizes a memory store using past sessions. The one created in this Python SDK call is charged at Claude Opus 5.6 rates:

```python
dream = client.beta.dreams.create(
    inputs=[
        {"type": "memory_store", "memory_store_id": store_id},
        {"type": "sessions", "session_ids": [session_a, session_b]},
    ],
    model="claude-opus-5-6",
    instructions="Focus on coding-style preferences; ignore one-off debugging notes.",
)
```